**Inbound and outbound traffic get separate panels in a claude-tag-oncall ingress/egress graph, correct?**

They don't. The plugin's charts reference puts in and out on one panel and in the same units, either bytes/s or requests/s. The reason it gives is that asymmetry between the two directions then becomes visible. Panels are split by boundary instead, a boundary being a point that traffic crosses, such as a cluster edge or a load balancer. When several boundaries are involved, each one gets its own panel, and each panel shows both directions together.